**Reading another linked organization's plugins or connectors**

A Compliance Access Key may cover a whole Claude Enterprise parent organization, yet one read from the Admin API's Plugins API does not span the tree. It returns data for a single organization, by default the linked one the key was created in. The beta Connectors API follows that same rule. Reaching a sibling organization means naming it in the request, by bare UUID or by its ID with the `org_` prefix, and the query parameter that carries it is `organization_id`.